**Which tools does ShipHero MCP expose to Claude? I'd like the exact names.**

The ShipHero MCP plugin's listing in the Claude marketplace names six tools:

- `shiphero_mcp_instructions`
- `shiphero_mutation_execute`
- `shiphero_query_execute`
- `shiphero_schema_describe`
- `shiphero_schema_search`
- `shiphero_schema_validate`

Every name starts with `shiphero_`. Three of them share the `shiphero_schema_` prefix and end in `describe`, `search` and `validate`. Two end in `_execute`, one named for queries and one for mutations. The remaining tool is `shiphero_mcp_instructions`. The plugin that provides these tools connects Claude to the ShipHero Public API.